**`/plan-payroll` and the bill, reorder and tax commands**

`/plan-payroll`, a command in the Claude for Small Business plugin, checks that the business will have the cash, chases overdue invoices, and gets the payroll run ready for the owner to submit. Three related commands cover other recurring work:

```
/pay-the-bills
/restock
/tax-prep
```

In order, they handle bills, reorders, and quarterly taxes or 1099s.